**My understanding is that a PayPal refund shouldn't automatically count as a discrepancy in the month-end-prep reconciliation. Correct?**

Correct, with one condition. According to the settlements reference in the month-end-prep skill of Anthropic's Small Business plugin, PayPal refunds appear as negative amounts with a `transaction_type` of `T1107` or `T1114`, and they should offset the original sale. The reference says not to flag a refund as a discrepancy against the QuickBooks register unless there is no corresponding QuickBooks credit. A refund with a matching credit in QuickBooks passes without a flag, while a refund with no such credit is the case that may be flagged.